**Where a hotel booking with Brek is completed**

Signing in, getting exact private prices, paying and finalizing a booking all take place on brek.com, where Brek's Claude marketplace listing says they are completed securely. That statement appears in the description of a plugin for searching hotels, comparing public rates with private wholesale rates, and booking on Brek with what the listing calls "transparent markups". The plugin it describes is Brek - Hotel Wholesale Booking.